Not every resource on a Managed Agents session has an identifier. Memory stores, which appear with the type `memory_store`, come back without an `id`, so PHP code that collects resource IDs has to pass over them. To see what is attached to a session, a developer using the Claude PHP SDK iterates over the `data` property returned by the beta method `$client->beta->sessions->resources->list()`, which takes the session ID.

```php
$ids = [];
foreach ($client->beta->sessions->resources->list($session->id)->data as $entry) {
    if ($entry->type !== 'memory_store') {
        $ids[] = $entry->id;
    }
}
```